A tool from a private registry may be absent in a Claude Code cloud session because the environment's setup script skipped its install. That happens by design when the script guards the step like this:

```bash
if command -v with-network-secrets; then
  with-network-secrets npm install -g @example/cli --registry https://npm.example.com
fi
```

The guard exists because not every session starts with `with-network-secrets`, the prefix that passes a saved network secret (here, the one for `npm.example.com`) to a command's HTTPS requests. To recover from a skipped install, have Claude try `npm install -g @example/cli --registry https://npm.example.com` in the running session, with no prefix.